A single Messages API request can be covered while the code execution container it uses is not. The dividing line is data that a Claude Platform feature stores for its own use, a category that also includes Claude Managed Agents sessions, Batch API results, and Files API uploads. Model choice plays no part: Messages API requests to any model are covered once the workspace is configured. This is the coverage rule of Enterprise Frontier Safeguards (EFS), Anthropic's Zero Data Retention beta.